Luis shared a Claude Code slash command with a designer who tried it in a plain folder, where it failed because it needs Git. She also had no idea that a different command would have suited her task better.

According to the `documentation-patterns.md` reference in the plugin-dev plugin's command-development skill (GitHub repository anthropics/claude-plugins-official), the HTML documentation comment in a command file has a place for each of these. REQUIREMENTS lists prerequisites: dependencies, permissions and environmental setup. RELATED COMMANDS makes connections to similar commands, complementary commands and alternative approaches.

The template's versions read:

```markdown
REQUIREMENTS:
  - Git repository
  - Branch must exist
  - Permissions to read repository

RELATED COMMANDS:
  /other-command - Related functionality
  /another-command - Alternative approach
```

Luis can list the Git repository as a prerequisite under REQUIREMENTS and name the better-suited command under RELATED COMMANDS, so both facts are in the file the designer already has.